Significantly faster output token generation is available to Claude Managed Agents agents at premium pricing through the `fast` inference mode, while `standard` is the default. Only some models support the faster mode, and an invalid combination is rejected at create time. To see which mode an agent uses, the public beta Anthropic Terraform provider offers a read-only String in its `anthropic_beta_agents` data source, `items.model.speed`.

```hcl
data "anthropic_beta_agents" "agents" {}

output "speeds" {
  value = data.anthropic_beta_agents.agents.items[*].model.speed
}
```